Sofia, a freelance developer on the Pro plan, connected her booking server to Claude by adding it herself and saw its instruction package load in a chat. She takes that as proof that it will behave the same for a client on Enterprise.

Her test used a custom connector serving skills over MCP, and Claude skips the limits on scanned skills for a custom connector unless the Enterprise organization has security scanning turned on. Her chat never applied them. If her client has scanning on, Anthropic scans the skill and those limits matter.

Sofia therefore checks them by hand. The server must return all listed files in less than 55 seconds in total. The skill must contain no archives, compiled or minified code, or system files such as `.DS_Store`. Each path must fit 400 bytes and 10 segments, including the skill's folder, with only letters, digits, `.`, `-`, and `_`.